After an all-day hackathon, an engineering manager named Tomas asks what each participant spent on Claude between 09:45 and 17:30 UTC. The totals his script returns seem to cover slightly different hours than he requested.

His script calls the legacy Claude Enterprise report `GET /v1/organizations/analytics/user_cost_report` (Get Per-User Cost, which needs an API key with the `read:analytics` scope) and omits `bucket_width`, the parameter that splits results into time buckets. Without it, each row aggregates the whole requested range, and the requested `starting_at` and `ending_at` are each rounded down to the hour. His 09:45 became 09:00 and his 17:30 became 17:00.

Tomas can request boundaries that fall on the hour, so that rounding changes nothing. For minute-level buckets he can set `bucket_width=1m`, which requires `ending_at` and limits the range to 24 hours. For a new integration, `GET /v1/organizations/analytics/cost` is the endpoint to use.